**For tax-loss harvesting in TRES Finance, I assume MAX_LOSSES is the one, since it should sell my most expensive lots first. Have I got that right?**

Yes. The tres-cost-basis skill in the TRES Finance plugin for Claude Code describes the MAX_LOSSES cost basis strategy as selling the highest-cost lots first, which maximizes realized losses, and it links that strategy to tax-loss harvesting. Its counterpart, MAX_GAINS, works the other way round: it sells the lowest-cost lots first and so maximizes realized gains. Both strategies order lots by cost, whereas FIFO and LIFO order them by when they were acquired.